**Merging streamed deltas with the final message**

A live view of a Claude Managed Agents thread (beta header `managed-agents-2026-04-01`) has to build up preview text from `event_start` and `event_delta` events, then replace it with the complete buffered event. The Anthropic Python SDK does this bookkeeping through a helper in `anthropic.lib.sessions` named `accumulate_managed_agents_event`. Begin with `None` and feed in each relevant event `ev` from the stream:

```python
from anthropic.lib.sessions import accumulate_managed_agents_event

snapshot = None
# for each event_start, event_delta or agent.message event ev:
snapshot = accumulate_managed_agents_event(snapshot, ev)
```

Don't share a snapshot across connections: a coordinator stream and two child streams call for three accumulators.